Seeing a teammate get hours back each day is what persuaded Anthropic's business development team to adopt an internally built email-drafting tool. Its co-builder, John Albert, was a business development representative (BDR) who often emailed customers past midnight. Other members of the sales organization had picked the tool up within 24 hours of a Slack post by its creator, Jared Sires, and saw similar results. Anthropic's June 5, 2026 profile of Sires identifies the tool as CLAFTS, or Claude Drafts.